**Odd one: in the Python SDK, one of my `output_format` calls to Claude Opus 5.6 raises TypeError and another works fine. Why the difference?**

It depends on what you pass. `output_format` is the deprecated parameter for structured outputs, replaced by `output_config.format`. In version 1.0 and later of the Python SDK, giving it a schema dictionary makes the SDK raise a `TypeError`, so move that dictionary to `output_config.format`.

A Pydantic model handed to `parse()` or `stream()` through `output_format` is treated differently. The SDK sends it to the API as `output_config`, so the call works as written and needs no beta header. If your working call uses a Pydantic model this way, you can leave it alone when migrating.